Mara runs a small candle business out of her garage and ships around thirty orders a week. She already uses Claude to draft product descriptions and answer customer emails, and she has started wondering whether the shipping side could live in the same place, since she keeps switching windows to handle it.

The Claude marketplace lists a plugin called EasyPost for this. It connects a user's EasyPost account so that the person can manage shipping from Claude, and its tagline reads "Make smarter shipping decisions, instantly." Because Mara's shipments already go through EasyPost, she can use the "Add to Claude" button on the listing, connect her account, and then raise shipping questions in the same conversation where she does her other work.